A finance partner at a retail chain has joined the committee that oversees Claude Enterprise. She wants to learn about keeping costs in check and about telling whether employees use the product, while a colleague worries about teams tailoring it in their own ways.

Three parts of the Claude Academy course "Deploying Claude Enterprise with confidence: The five decisions that shape your rollout" carry lesson titles that match these concerns. Governance has one lesson, "Governing customizations". Spend has two, "Spend caps" and "Managing spend". Visibility also has two, "Visibility: what you can measure" and "Adoption signals".

She would go to the Spend part for her cost question and to the Visibility part for her usage question, and she can point her colleague to "Governing customizations". In the course outline, Governance comes first among the three, then Spend, then Visibility.